For a veterinary supply catalog, dozens of parallel workers call an in-house stock lookup. The developer is sketching one listener per worker, plus a routing table to send each answer back to the right place.

Claude Managed Agents (beta) makes both unnecessary. The workers are threads of a dynamic workflow run, which the agent starts for many-piece work. Their calls that need your client (a custom tool, a tool confirmation, or a sandbox tool on a self-hosted sandbox) appear on the primary thread's stream, which is the session-level event stream the app already reads.

Each event's `session_thread_id` names the run thread that made the call, which is handy for logs. The reply doesn't need it: answer with the `tool_use_id` or `custom_tool_use_id` alone. A single handler on the session stream covers every stock lookup in the run.